**`Parameters` on `BatchExecuteStatement`**

`BatchExecuteStatement`, the Amazon Redshift Data API action for running multiple statements in one transaction, accepts a `Parameters` field. It is one array of name/value pairs shared by every statement in the batch. An individual statement can use a subset of the array, but every parameter must be referenced by at least one statement. The redshift-api skill in Anthropic's claude-tag-plugins repository states this rule. An entry has the shape below and is referenced in SQL as `:id`:

```json
"Parameters": [{"name": "id", "value": "42"}]
```